**Proving the setup on small data first**

Before real sequencing data goes through an nf-core pipeline, a trial on small data has to succeed. The trial combines the `test` and `docker` profiles and pins the version with `-r`. An RNA-seq project would run:

```bash
nextflow run nf-core/rnaseq -r 3.22.2 -profile test,docker --outdir test_rnaseq
```

Other pipelines follow the same template:

```bash
nextflow run nf-core/<pipeline> -r <version> -profile test,docker --outdir test_output
```

This required trial is Step 3, "Run Test Profile", of the `nextflow-development` skill in Anthropic's Bio-Research plugin.